Processing raw bytes rather than readable text is within an agent's reach, provided it applies tools suited to the format. For that reason a developer can mount such content directly in a session of Claude Managed Agents, which is in beta. Binary files appear among the supported file types next to source code, data files, documents and archives, and like every mounted file they arrive in the sandbox as read-only copies.